**Q: If you drop a card somewhere it can't go in Canopy, the spec has it shake, doesn't it?**

Yes. An invalid drop triggers a 300ms shake animation in the Canopy build plan, the specification for a JIRA-like app kept at `prompts/canopy/BUILD_PLAN.md` in Anthropic's archived `riv2025-long-horizon-coding-agent-demo` repository.

The shake is one of five drag-and-drop states that the plan defines. On pick-up, the item scales to 1.02, its shadow increases and it rotates slightly, over 100ms. While being dragged, it has its opacity reduced to 0.9. The drop target is marked with a border highlight and a background tint. On a drop, the item scales back and snaps into position with a 200ms spring.